Wedding venues subscribe to a PHP booking platform, and its developer is tired of associative arrays with guessed keys when Claude summarizes sales inquiries. A typed class can define the answer instead. Structured outputs on Claude Platform make Claude's reply follow a JSON schema, and the Claude PHP SDK derives that schema from a class's PHP 8 property types, then transforms it.

```php
use Anthropic\Lib\Concerns\StructuredOutputModelTrait;
use Anthropic\Lib\Contracts\StructuredOutputModel;

class ContactInfo implements StructuredOutputModel
{
    use StructuredOutputModelTrait;

    public string $name;
    public string $email;
    public string $plan_interest;
    public bool $demo_requested;
}

$message = $client->messages->create(
    maxTokens: 1024,
    messages: [['role' => 'user', 'content' => 'Extract the key information from this email: ...']],
    model: 'claude-opus-5-6',
    outputConfig: ['format' => ContactInfo::class],
);
```

The class needs both pieces, the `StructuredOutputModel` interface and the `StructuredOutputModelTrait` trait, and `$client` is a `new Client()`. The class name goes under the `format` key. `$message->parsedOutput()` returns a `ContactInfo` instance on success, or `null` or an error array if parsing fails.